**Details that help Anthropic assess a concern**

Screenshots of the response in which personal data appears, or other details of that response, help Anthropic evaluate a concern about Claude's output. So do the prompt that was used and any URLs referenced, together with the name and email address of the person writing in. Anthropic asks for as much relevant detail as possible, and these items are its examples of what belongs in a privacy rights request about personal data in a Claude response, under the guidance for consumer plans such as Free, Pro and Max.